Model deprecations is the Anthropic page whose dates apply to Claude models on Microsoft Foundry. It also gives the meaning of lifecycle terms such as Deprecated and Retired. There is one exception to its dates: Foundry can have a date of its own for a model, and in that case Deprecation history is where that date is given.